Neither a personal GitHub account nor an organization whose App installation is suspended qualifies for Claude Tag Bundle repositories. A github.com organization qualifies with two things: Claude's GitHub App installed, and a connection in claude.ai. An organization on a GitHub Enterprise host qualifies when the host is set up in claude.ai and that host's GitHub App is installed in the organization. Either way, the App's reach is whatever the installation covers. The beta Claude Tag API, for Claude Enterprise organizations only, calls this a connected GitHub organization.